A Claude Agent SDK server that holds both `get_temperature` and `get_precipitation_chance` can have its calls pre-approved in two ways. One is to name each tool separately by its fully qualified name. The other covers all of the server's tools in a single entry that ends in `*` in place of the tool name. For a server keyed `weather`, that wildcard entry is `mcp__weather__*`, placed in Python's `allowed_tools` or TypeScript's `allowedTools`.

```python
# Each tool individually
allowed_tools=[
    "mcp__weather__get_temperature",
    "mcp__weather__get_precipitation_chance",
]

# Every tool the server exposes
allowed_tools=["mcp__weather__*"]
```